**We pin older versions for regression testing, Claude Opus 4.5 and Claude Haiku 4.5 among them. How far back do Opus, Sonnet and Haiku go on Claude Models on Google Cloud (Anthropic managed)?**

Both of your pins are offered, but Claude Opus 4.5 is deprecated. The three families on Claude Models on Google Cloud (Anthropic managed) are:

* **Opus:** `claude-opus-5-6`, `claude-opus-5-5`, `claude-opus-5`, `claude-opus-4-8`, `claude-opus-4-7`, `claude-opus-4-6`, and the deprecated `claude-opus-4-5-20251101`
* **Sonnet:** `claude-sonnet-5-6`, `claude-sonnet-5-5`, `claude-sonnet-5`, `claude-sonnet-4-6`
* **Haiku:** `claude-haiku-5-5`, `claude-haiku-4-5-20251001`

Only Claude Opus 4.5 and Claude Haiku 4.5 carry a date suffix in their IDs. These IDs are identical to the Claude API's, and the offering follows the Claude API's lifecycle schedule, so check those deprecation dates for your Opus 4.5 tests.